`setup-zoom-mcp` and `debug-zoom` fill the last two rows of the routing table in `start`, the entry skill of Claude's partner-built Zoom plugin in anthropics/knowledge-work-plugins. Each row of the table links a user goal to the skill that takes it on. `setup-zoom-mcp` is assigned requests to use Zoom-hosted MCP for AI workflows, and `debug-zoom` is assigned requests to debug a broken integration.